**`output_format=Model` with Pydantic**

`output_format=Model` passes a Pydantic model to `parse()` or `stream()` in the Anthropic Python SDK to request Claude structured outputs. It shares a name with the API's deprecated `output_format` field, yet it requires neither a code change nor a beta header, because the SDK sends the model as `output_config`. With `client` as the SDK client:

```python
from pydantic import BaseModel

class ContactInfo(BaseModel):
    name: str
    email: str

response = client.messages.parse(
    model="claude-opus-5-6",
    max_tokens=1024,
    messages=[{"role": "user", "content": "John Smith (john@example.com) wants a demo."}],
    output_format=ContactInfo,
)
```